A Replay Theater replay, the set of file-edit diffs that this Claude Code mod records from a turn, stays available until the next turn that edits files. A turn with no edits keeps the previous replay. The replay is held in memory for the current session only, so it is lost when Claude Code restarts or when the plugin reloads.